**Q: Has Anthropic published anything about how it secures its own development process now that AI writes so much of the code?**

Yes. "How Anthropic secures its AI-native software development lifecycle" is an article by Jason Clinton, Anthropic's Deputy CISO, dated July 21, 2026. In it he describes how Anthropic's Security Engineering team secures its software development lifecycle (SDLC), covering the security processes at specific stages along with the core principles behind them. Clinton intends the article to be combined with Anthropic's Zero Trust for Agents framework, which had been published shortly before. He says that everything in the article uses security design ideas from that framework in the implementation.